**I've got an `org:admin` OAuth token. Does that let me archive any federation rule in the organization, whatever it grants?**

Not necessarily. Each federation rule in the Claude API has an `oauth_scope` field, and that value decides what an OAuth token can do with the rule. Using an OAuth token, you can manage rules, archiving included, whose `oauth_scope` is `workspace:developer` or `workspace:inference`. For a rule with any other scope, you may need a Console session instead. Check the rule's `oauth_scope` before scripting a call to `POST /v1/organizations/federation_rules/{federation_rule_id}/archive`, and keep in mind that an Admin API key is not an alternative, since that endpoint doesn't accept one.